`client.beta.memory_stores.create` is the `anthropic` Python SDK call that creates a Managed Agents memory store, the kind of store that holds the wiki in the knowledge-wiki quickstart (anthropics/claude-quickstarts). If it returns a permission error, the user should ask their organization's admin whether Managed Agents was turned off or the API key was restricted. Managed Agents is in beta and is enabled by default for API organizations. The same advice covers a permission error on `client.beta.agents.create`.